**Keeping the history consistent by writing to it last**

A pause for background work can last minutes, and an error may occur during it. An async tool loop on the Claude Messages API guards against a stored call with no result by touching the history only at the end of a pass. Before that, Anthropic's Python version sets the time limit for holding `wait`, gathers finished background results through `take_finished(limit)`, replies to the ordinary calls, and replies to `wait` once all new calls have started. Only then come `add_response(response.content)` and `add_results([*first_results, *late_results])`, with this response's first results ahead of the late ones. The function with this sequence is `run_loop`.